The Zoom plugin's Token and Scope Troubleshooting guide, in Anthropic's knowledge-work-plugins repository, offers a rule of thumb for matching tokens to tasks. Zoom REST calls generally require OAuth access tokens, either Server-to-Server (S2S) or user-based depending on the endpoint. SDK join flows require an SDK JWT/signature (JWT meaning JSON Web Token), plus product-specific tokens in some cases. The Zoom plugin is a partner-built plugin for Claude.